**Seeing how members progress through Claude Academy courses**

An administrator who wants to know which Claude Academy courses members have enrolled in, started or finished can read that data through the Claude API. Three things have to be true first: the organization is on Claude Enterprise rather than Claude Platform (Claude Console), HIPAA readiness is not enabled for it, and the caller holds an Admin API key scoped with `read:academy`. With those in place, a GET request to `https://api.anthropic.com/v1/organizations/academy/enrollments` lists the records. That operation is named List Academy Enrollments.